**OpenAI Ads by Markifact: What the Plugin Is**

OpenAI Ads by Markifact is a plugin listed in the Claude marketplace. "OpenAI Ads" means ads in ChatGPT, and the plugin lets a person create, manage and report on those ads while working in Claude. Its listing offers an "Add to Claude" link.

The advertising work is done by what the listing calls "Markifact's OpenAI Ads (ChatGPT ads) MCP." According to that listing, the MCP has three kinds of duties. It builds the structure of an advertising effort: campaigns, ad groups and ads. It manages budgets, bids, audiences, pixels and product feeds. It also pulls performance reports. These duties correspond to the three verbs in the plugin's opening description, which are create, manage and report.

One condition applies to all of this. The listing states: "Every change waits for your approval." A new ad group, an adjusted bid or a revised budget is therefore held until the user agrees to it.

The plugin is packaged in three parts. The first is a connector named Markifact, which connects to api.markifact.com. The other two are skills, each described in the listing by what it covers and when to use it. They are named getting-started and openai-ads. The first skill concerns the use of the Markifact plugin itself, and the second concerns work on OpenAI Ads through Markifact.